`LOAD-CLAIMS.md` is a guide inside the fraud-detection skill of the healthcare plugin in the GitHub repository anthropics/healthcare, at `plugins/healthcare/skills/fraud-detection/LOAD-CLAIMS.md`. It describes how to map a payer's raw claims into the skill's canonical schema, the fixed table layout that the skill's detectors read. Claude follows it in two situations: when step 1 of the skill's `SKILL.md` finds that no claims database exists yet, and when the user points at raw claims data.